**Turn caps and last-call messages**

A turn cap is a limit on model calls, enforced by your code, for a Claude API agent loop that never records an answer. It is a crude stop and should be paired with a last-call message, which tells the model its next call is its last. Without that message the cap ends the task mid-lookup with no answer. With it, the model spends its final call recording its best answer.